**`listPastCallMetrics` and `listTrackedLocations`**

`listPastCallMetrics` and `listTrackedLocations` are two of the 11 Dashboard operations in the Zoom Phone API. The first lists past call metrics and the second lists tracked locations. Each is a GET request under the `/phone/metrics/` prefix, according to the Phone endpoint inventory in the partner-built Zoom plugin of Anthropic's knowledge-work-plugins repository.

```
GET /phone/metrics/past_calls          listPastCallMetrics
GET /phone/metrics/location_tracking   listTrackedLocations
```